**Q: I maintain a Claude Code plugin that belongs to our organization. When it reads or sets an environment variable, can hooks from user-installed plugins step in and alter the result?**

With the sec-default mod seated, those operations bypass them. The plugins a person installs sit in Claude Code's user tier, and sec-default sends an organization's own plugin's environment reads, environment writes and log lines on past that tier's hooks. The three events concerned are `env.get` for reads, `env.set` for writes and `ui.log` for log lines. When your plugin calls `$.env.get`, the answer comes from past the user tier's hooks and reflects the environment as written.